**How do I send a follow-up prompt to the same agent in the Python Claude Agent SDK without starting over?**

Open one `ClaudeSDKClient` and call `query()` on it once per turn, consuming `receive_response()` after each call. The Claude Cookbook vulnerability detection agent (April 22, 2026, `claude-opus-4-7`) runs its two threat-modeling turns in this pattern:

```python
async with ClaudeSDKClient(options=tm_options) as tm_agent:
    await tm_agent.query(BOOTSTRAP_PROMPT)
    async for msg in tm_agent.receive_response():
        print(msg)
    await tm_agent.query(INTERVIEW_PROMPT)
    async for msg in tm_agent.receive_response():
        print(msg)
```

Here `tm_options` is a `ClaudeAgentOptions` object, `BOOTSTRAP_PROMPT` asks for a draft threat model, and `INTERVIEW_PROMPT` supplies the application owner's answers. Because both turns share one client, the second can see the first turn's tool results without the code being sent again. Read each response stream to its end before the next `query()`.